Before writing a form for her team's internal admin tool, Mei wants to know which boxes to mark mandatory when someone adds a trusted token signer to the company's Anthropic organization.

The form will call Create Federation Issuer, a beta endpoint of the Claude API at `POST /v1/organizations/federation_issuers`, which registers an OIDC issuer for workload identity federation. Only two body parameters are required, and both are strings. `issuer_url` is the value matched against a token's `iss` claim and needs at least one character. `name` is the issuer's slug identifier.

```json
{
  "issuer_url": "https://token.actions.githubusercontent.com",
  "name": "github-actions"
}
```

Three more body parameters are optional: `check_jti`, `jwks` and `max_jwt_lifetime_seconds`. The `anthropic-version` and `anthropic-beta` headers are optional too. Her tool must still authenticate with an OAuth access token that has the `org:admin` scope, since Admin API keys are not accepted.